Teachers on a PHP e-learning site ask an assistant to copy an entire course, videos included, into a new term. Copying takes minutes, and the assistant says nothing until it finishes.

This is a job for async tools on the Claude Messages API. The site answers the copy call straight away with a `tool_result` marked as running, which frees Claude to tell the teacher what is happening. A second `tool_result` for that call follows when the copy is done. The site must also declare the wait tool, which Claude calls when it has nothing else to do or say until a result arrives. In the PHP SDK:

```php
use Anthropic\Messages\WaitTool20261101;
use Anthropic\Messages\ToolResultBlockParam\Status;

$client = new Client(requestOptions: ['maxRetries' => 10]);
$waitTool = WaitTool20261101::with(maxWaitSeconds: 600);

// named argument inside ToolResultBlockParam::with(...)
// status: Status::RUNNING
```

Ten retries protect the loop against a short API overload. The block can't combine `status` with `is_error`.